"KPMG's Todd Lohr on AI when your data is also your clients' data" is an interview that Anthropic published in the Perspectives category on claude.com, dated November 23, 2026. Its subject, Todd Lohr, is KPMG US Vice Chair and Head of Client Technology & Innovation. The conversation covers adopting frontier AI and building safeguards at the same time. Lohr's focus at KPMG is bringing AI to clients through products and platforms, and he has worked on the firm's AI capabilities for more than a decade.